**Q: I heard the Design type has a "never emoji" rule, so I figure worksheets from the `k12-lesson-differentiation` skill have to be pretty plain. Is that so?**

No. Anthropic's skill welcomes color, illustration, picture cues and emoji. It explains that the Design type's "never emoji" rule is about icons in polished design work, while picture cues on a child's page are fine and print fine. The skill asks Claude for handouts that are warm, visual, generous and instantly clear about what to do first. That means big, friendly type for young readers, a place of honor for the rule or big idea, and open room to write. When the teacher has named a language, a home-language gloss goes beside key words.